Claude for Manufacturing does not treat a rate as a credential. A rate is the plant's answer to a question the `onboarding` skill asks, and it is stored. When a user types one in step 10, or in a step 10 update such as "our labour rate is X, write it into the config", it goes into the approval draft and is written only after a yes, unless that rate is already set in the environment. The draft is the one place in the conversation where a typed rate is restated; elsewhere it is "the rate you gave".